**When a plugin version fails or the scanner can't take it**

Suppose the latest version of a plugin bundle sent to the Claude directory doesn't pass, or the directory's scanner is unable to fetch the plugin or accept it. The next move belongs to the developer: read the required changes on the plugin's page in the developer portal, push a fix, and submit again. The portal marks a plugin in this position with the status **Needs changes**.